# User Profiles in the Claude API and How to Look One Up

Many companies build a product on Claude and serve their own customers through it. The Claude API calls such a company a platform, and it lets the platform keep a record of each entity it serves. That record is a user profile. The entity can be an end-user of the platform's product, or it can be a company that the platform resells Claude access to.

Every user profile has an ID that begins with the prefix `uprof_`, for example `uprof_011CZkZCu8hGbp5mYRQgUmz9`. The ID has two uses.

The first use is lookup. The Get User Profile endpoint, which belongs to the beta part of the Claude API, fetches a single profile so that you can check the details stored for it:

```
GET /v1/user_profiles/{user_profile_id}
```

The endpoint has one path parameter, `user_profile_id`. It is a string and holds the `uprof_...` ID of the profile you want. The response is a `BetaUserProfile` object, the API's representation of the record.

The second use is attribution. A request can state which entity it was made for by sending the profile's `id` in the `anthropic-user-profile-id` header. Three kinds of request accept this header for attribution: Messages, Message Batches and token counting. A reseller, for instance, can put a customer company's profile ID in that header on a Message Batches request, and the request is then attributed to that company.

The same value therefore appears in two places: in the URL path when you read a profile, and in a header when you attribute a request to the entity the profile describes.